A financial modeling app is moving its code execution tool from `code_execution_20260120` to `code_execution_20260521`, and the developer is preparing a search-and-replace across many custom tool definitions that name the older version as a permitted caller. The Claude API makes that edit unnecessary.

`allowed_callers` is the tool property that restricts who can call a tool, including code running in the code execution sandbox. It accepts both `"code_execution_20260120"` and `"code_execution_20260521"`, and the two values are interchangeable. A request using either code execution tool version satisfies tools that list either caller.

So a tool carrying this property stays callable from sandboxed code when the request declares `code_execution_20260521`:

```json
"allowed_callers": ["code_execution_20260120"]
```

The reverse holds as well: a tool listing `"code_execution_20260521"` is satisfied by a request that declares `code_execution_20260120`.